**Q: We let automated updates pull in minor and patch releases of the Anthropic PHP SDK. Could one of those quietly shift us onto a different Claude API version?**

No. Every request to the Claude API uses an API version, and the Anthropic PHP SDK derives it from the major version that you have installed. Your requests use whichever API version was current when that major version was released.

Minor and patch releases leave the major version unchanged, so they leave the API version unchanged as well. You move to a new API version by upgrading to a new major version of the SDK. As a concrete case, SDK version 1.0.0 is the first to use API version `2026-10-21`.